After his administrator froze updates across the company, Javier Pillay noticed that one of his Claude Code plugins still changed between Monday and Tuesday. The managed settings clearly contained this block, and every other plugin had stayed put:

```json
{
  "env": {
    "DISABLE_AUTOUPDATER": "1"
  }
}
```

The plugin that moved had a `command` source, meaning Claude Code runs a command and installs that command's output as the plugin. `DISABLE_AUTOUPDATER` turns off plugin auto-update for marketplaces, but plugins with a `command` source are not covered by it. For every such plugin that is enabled, Claude Code runs the command again in each session, and whenever the output differs from before, it installs the new output. An administrator who expects a complete freeze has to account for enabled `command`-source plugins separately from this variable.